# Briefing: The Reconciliation Skill in Anthropic's Finance Plugin

**What it is.** Anthropic's GitHub repository anthropics/knowledge-work-plugins contains a finance plugin, and the file `finance/skills/reconciliation/SKILL.md` defines its reconciliation skill. The skill compares general ledger (GL) balances to subledgers, bank statements or third-party data. Its argument hint is `<account> [period]`.

**When to use it.** It is intended for bank reconciliations, GL-to-subledger reconciliations, intercompany reconciliations, and identifying and categorizing reconciling items, which are the individual differences between two records. Aging analysis and escalation are covered as well.

**The three reconciliation types.**

- *GL to subledger.* The balance of a GL control account is set against the detailed subledger behind it. Accounts receivable is checked against the AR subledger aging, accounts payable against the AP subledger aging, fixed assets against the fixed asset register, inventory against the inventory valuation report, prepaid expenses against the prepaid amortization schedule, and accrued liabilities against accrual detail schedules.
- *Bank.* The GL cash balance and the bank statement balance are taken at the same period-end date. The preparer finds outstanding checks, deposits in transit, and bank charges, interest or adjustments the GL has not yet recorded, then brings both sides to an adjusted balance.
- *Intercompany.* Balances between related entities must net to zero on consolidation. For each entity pair, one entity's receivable is compared with the other's payable, differences are resolved, recording on both sides is confirmed, and the elimination entries are verified.

**Limits.** The skill states that it assists with reconciliation workflows but does not provide financial advice. It says that all reconciliations should be reviewed by qualified financial professionals before sign-off.